In the TypeScript SDK, `fallbacks` belongs to the beta surface of the Claude API. It names a model that re-runs a request after a policy decline, and it is passed to `client.beta.messages.create` alongside a `betas` array holding a server-side fallback value:

```typescript
import Anthropic from "@anthropic-ai/sdk";

const client = new Anthropic();

const response = await client.beta.messages.create({
  model: "claude-fable-5-2",
  max_tokens: 16000,
  betas: ["server-side-fallback-2026-07-01"],
  fallbacks: [{ model: "claude-opus-4-8" }],
  messages: [{ role: "user", content: "Review this function." }],
});
```

Here Claude Fable 5.2 runs first and `claude-opus-4-8` is the fallback. The array form shown also accepts `server-side-fallback-2026-06-01`, while any other `server-side-fallback-*` value returns a 400.